**Python example: 128000 max_tokens, only the finished message**

*I need a long analysis from `claude-opus-5-6` and don't care about intermediate events. What does the code look like in the Anthropic Python SDK?*

Open a stream, then call `get_final_message()`, which collects every event into the complete `Message` object:

```python
client = anthropic.Anthropic()

with client.messages.stream(
    max_tokens=128000,
    messages=[{"role": "user", "content": "Write a detailed analysis..."}],
    model="claude-opus-5-6",
) as stream:
    message = stream.get_final_message()

for block in message.content:
    if block.type == "text":
        print(block.text)
```

The stream is there because the SDK requires streaming for large `max_tokens` values, to avoid HTTP timeouts. Afterward, `message.content` is a list of content blocks. The loop checks for `block.type == "text"` and reads `block.text` from those blocks only.